The `/claude-api hillclimb` flow iteratively improves a Claude-powered app against a fixed eval: run the eval, read the failures, change something in the codebase, and run again. Its first hard prerequisite is a runnable eval script. That script is a program launched from the command line, which exercises the app against a fixed set of prompts and prints a score. The flow opens by asking whether such a script exists, and if it does, asks for the command and the place where it writes per-case results.